`anthropic-beta: experimental-claude-tag-2026-10-21` is the beta header in the example request for List Slack Workspaces, a method of the Claude API's beta Claude Tag API. The example pairs it with the version header `anthropic-version: 2026-10-21`. Both go on the call to `GET /v1/organizations/claude_tag/slack_workspaces`, which lists the set-up Slack workspaces an organization owns.

```bash
curl https://api.anthropic.com/v1/organizations/claude_tag/slack_workspaces \
    -H 'anthropic-version: 2026-10-21' \
    -H 'anthropic-beta: experimental-claude-tag-2026-10-21' \
    -H "Authorization: Bearer $ANTHROPIC_API_KEY"
```